**What to remove before a clinic document goes out**

Before a document produced with Anthropic's Claude for Law School Clinics plugin leaves the clinic, one piece of text has to come off. All outputs, whichever skill produced them, carry a baseline marker saying that a student must analyze the work and an attorney must review it. That marker exists for review and does not belong in what a client reads. Its exact wording is `[AI-ASSISTED DRAFT — requires student analysis and attorney review]`.